Two models with very different base input prices can charge the same amount for cached tokens. Claude Fable 5.2 takes 2.5% of $8 and Claude Opus 5.6 takes 5% of $4, so both land on $0.20 per million tokens, while Claude Sonnet 4.6 takes 10% of $3, or $0.30. Claude Fable 5.1, Mythos 5.2 and Mythos 5.1 also use 2.5%, and Claude Opus 5.5, Sonnet 5.6 and Sonnet 5.5 use 5%. This model-dependent percentage is the prompt caching read rate.